**Q: My MCP tool calls a REST API. I assumed returning `Promise<any>` from the fetch function is fine, since I can't control what the API sends anyway. Is that the accepted approach?**

No. The Node/TypeScript MCP guide in Anthropic's mcp-builder skill (anthropics/skills, for projects already on v1 of `@modelcontextprotocol/sdk`) marks that as the bad pattern, because returning `Promise<any>` straight from the API call gives no type safety. Its preferred pattern defines a Zod schema, derives the TypeScript type from it with `z.infer`, and validates the response at runtime with `parse`:

```typescript
const UserSchema = z.object({
  id: z.string(),
  name: z.string(),
  email: z.string().email(),
  team: z.string().optional(),
  active: z.boolean()
});

type User = z.infer<typeof UserSchema>;

async function getUser(id: string): Promise<User> {
  const data = await apiCall(`/users/${id}`);
  return UserSchema.parse(data);  // Runtime validation
}
```

The function returns a typed `User` that has been checked against the schema.